**The `slack_grid_channel.slack` object**

`slack_grid_channel.slack` is a nested object under `sources` in `anthropic_beta_claude_tag_slack_channel`, the Claude Tag Slack channel resource of the Anthropic Terraform provider (public beta). It has two read-only String attributes. `channel_id` is Slack's identifier for the channel and starts with `C` or `G`, such as `C0456EFGH`. `workspace_id` is Slack's identifier for the workspace the channel is in and starts with `T`, such as `T0123ABCD`.

```text
sources.enabled.slack_grid_channel.slack.channel_id
sources.enabled.slack_grid_channel.slack.workspace_id
```